Model support for client-side fallback, Claude Platform's beta SDK middleware for retrying refused requests on listed models, covers five families:

- Fable: `claude-fable-5`, `claude-fable-5-1`, `claude-fable-5-2`
- Mythos: `claude-mythos-5`, `claude-mythos-5-1`, `claude-mythos-5-2`
- Opus: `claude-opus-5`, `claude-opus-5-5`, `claude-opus-5-6`
- Sonnet: `claude-sonnet-5-5`, `claude-sonnet-5-6`
- Haiku: `claude-haiku-5-5`

Fable, Mythos and Opus each contribute three versions, Sonnet contributes two, and Haiku one.